After Owen, a freelance mobile developer, added a second startup task to his Claude Code mod, the whole thing stopped loading. The error read `on("session.start") is registered twice without a matcher`.

He had called `on` two times for `session.start`, once per task, with no filter on either. A Claude Code mod must register each event once per matcher, a matcher being the optional filter object passed as the second argument to `on`. Two unfiltered registrations of `session.start` break that rule, and the module fails to load.

The fix is to put everything the mod does at session start in one hook, that is, one handler function:

```javascript
on('session.start', async ($, e, next) => {
  $.ui.log('First startup task')
  $.ui.log('Second startup task')
  return next(e)
})
```

With a single unfiltered registration for the event, that error no longer applies.